Among the AWS-related platforms, only one lists Managed Agents as well as the Messages API for adaptive thinking, where Claude sizes its reasoning to each request. It is Claude Platform on AWS. Both APIs there cover Claude Haiku 5.5; Claude Sonnet 4.6, 5, 5.5 and 5.6; Claude Opus 4.6, 4.7, 4.8, 5, 5.5 and 5.6; and Claude Fable 5, 5.1 and 5.2. Claude Mythos versions don't appear for either API on this platform.